AI Fluency for students on Claude Academy contains 5 lessons and 1 quiz and is listed at 3 hours. Among the three "Start here" courses in the Claude for higher education collection, it has the longest listed time. The course applies the 4D framework (delegation, description, discernment, diligence) to student life.